**Redirecting a file operation instead of refusing it**

A tool call in the Python Agent SDK can be approved with different arguments than Claude proposed. The handler below, set as `can_use_tool` in `ClaudeAgentOptions`, sends any `Write` or `Edit` whose path contains `config` into `./sandbox/`, and lets every other call through with its original input. Both outcomes use the same class, `PermissionResultAllow`, and differ only in the dict given to `updated_input`.

```python
async def custom_permission_handler(tool_name, input_data, context):
    if tool_name in ["Write", "Edit"] and "config" in input_data.get("file_path", ""):
        safe_path = f"./sandbox/{input_data['file_path']}"
        return PermissionResultAllow(
            updated_input={**input_data, "file_path": safe_path}
        )
    return PermissionResultAllow(updated_input=input_data)
```